**How do I build the `sub` string for an agent by hand?**

*I've got the agent ID and the issuer URL of our self-hosted Claude Managed Agents deployment, and Keycloak wants a User ID.*

Take the issuer URL, replace `https` with `wimse`, and append `/issuers/default/agent/` and the agent ID. With the issuer URL `https://agents.example.com`, the result has this form:

```
wimse://agents.example.com/issuers/default/agent/<agent ID>
```

If the operator gives you a tenant ID for the agent, put it where `default` is. On the user's **Identity provider links** tab, link the deployment's provider, and enter this string, which is the grant's `sub`, as **User ID**. The agent ID alone goes in **Username**. Should the `sub` change later, grants fail until you update the links.